**Quiz with answers: which skill area, or the system prompt?**

In the Claude for commerce blueprint, the shopping agent and the merchant agent have five skills each. The shopping agent loads its skills on demand: search and discovery, purchase research, planning toward a goal, customer care, and memory and personalization. The merchant agent's five are performance insights, inventory and operations, catalog and listings, pricing and promotions, and marketing campaigns. Match each item to its home.

**1. A customer asks when a parcel will arrive.**
Customer care. The shopping agent draws order, delivery, return, and policy answers from the business's own order and policy systems.

**2. A customer says, "Remember my shoe size."**
Memory and personalization. What a customer asks the agent to remember is applied in later sessions.

**3. An operator supplies a product spec sheet and wants the listing corrected.**
Catalog and listings. The merchant agent improves listing content and repairs catalog data using operator-supplied material.

**4. An operator wants a discount on winter coats.**
Pricing and promotions. The recommendation respects the store's guardrails and comes with a margin preview.

**5. An operator needs a plan to advertise a new range.**
Marketing campaigns. The draft specifies audiences, placements, and budget.

**6. A developer wants to edit the shopping agent's rules about how the cart and checkout work.**
None of the skills. Cart and checkout semantics sit in the system prompt, together with grounding and presentation rules, since the shopping agent needs these on most turns.